**`compact-2026-09-04` on requests with `thread`**

`compact-2026-09-04` is the beta header of compaction on demand, and sending it on a message thread (beta, Claude Messages API) is permitted. Using the feature is not. A request that includes `thread` returns a 400 error if it sets the `compaction` parameter, or if it sends a `compaction` block with a `signature`. Compaction on demand is the only feature that adds such a `signature`.